A daily crossword app has finished rewriting its puzzle service, and the old one in `acme/api` is now kept for reference. The developer wants Claude to keep reading it from Slack without changing it, and first thinks of simply adding the name to the read-only side.

A Claude Tag Bundle, which grants GitHub access wherever it is attached in Slack, has a write access list and a read-only list that can't overlap. A move therefore sends both lists in one request, as in this Python example:

```python
client = anthropic.Anthropic()

result = client.beta.organization.claude_tag.bundles.repositories.update(
    "capp_011CZkZjLP1cWxj5EtMmdgbq",
    repositories=["acme-labs/*", "acme/web"],
    read_only_repositories=["acme/api", "acme/docs"],
)
```

Had an `owner/*` entry covered `acme/api`, it would need replacing too. Another Bundle's write grant still lets Claude write in channels where it applies. The Claude Tag API is in beta (header `experimental-claude-tag-2026-10-21`) for Claude Enterprise organizations only.